A board-game designer named Olu keeps private rulebook drafts for an unannounced game on his website. His workaround has been a long, unlinked web address that he sends only to playtesters. Then a friend found a passage from the draft in a Claude answer that relied on web search.

Confidential or private content on a site needs password protection, so that only authorized users can access it. A password also prevents that content from appearing in Claude outputs that rely on web search, and it applies to all content types. Olu should put the drafts behind a password and give access only to his playtesters. One caution applies to him: because his draft already appears, password protection removes it from the search results only eventually, so he should not expect it to vanish the moment the password is set.